Priya runs financial planning at a mid-sized manufacturer, and every month-end leaves her team drained. She wants to see how other finance groups use an AI tool on that work, and she is most curious whether the vendor's own accountants rely on it.

Anthropic's on-demand webinar "How finance teams use Claude Cowork" speaks to that question. It shows how FP&A (financial planning and analysis) and controllership teams use Claude Cowork in four areas: forecasting, variance, close and consolidations. Anthropic's own finance team is among the teams covered, and how that team uses Cowork is one of the listed topics. The featured speakers both come from Anthropic: Lisa To, Head of Finance Systems and Transformation Office, and Tim Ross, Finance AI Product Lead. Because the webinar is on demand, Priya can watch it once her close is finished.